A DOE (doctrine of equivalents) candidacy row in the `/claim-chart` skill of Anthropic's litigation-legal plugin holds a one-paragraph function-way-result sketch, per-element flags for prosecution history estoppel and dedication-to-the-public risk, and citations to the evidence that would support the equivalent. Its header is:

```markdown
| [#-DOE] | Element | Accused feature | Function-way-result | PH estoppel? | Dedication risk? | State |
|---|---|---|---|---|---|---|
```

If the rows can't be produced, for example because accused-product evidence or prosecution history is lacking, the skill tells Claude to say so explicitly and route to `needs-evidence`.